Pulling a rep from rotation during PTO, asking why a lead went to a certain rep, and duplicating a pool under a new name with weighting turned on can each be a one-sentence request to Claude. Removing a rep from all their round robin pools, listing users whose calendar connection is broken, and fetching the booking link for a 30-minute intro meeting can be phrased just as briefly. These six requests are the sample prompts shown for the LeanData MCP plugin.